Mei, an embedded-systems developer, reaches her company's private plugin repository over SSH with a passphrase-protected key. She wants Claude Code to refresh her plugins unattended, and she wonders whether a passphrase request will interrupt her mid-session.

It won't. When background auto-update, Claude Code's unattended refresh of marketplaces and installed plugins after a session starts, is turned on for a private marketplace, its check for new commits uses her configured git credential helpers and never prompts. Nothing will ask her to type a secret, so authentication has to be ready beforehand. For an SSH remote, a key loaded in `ssh-agent` authenticates the check. Mei loads her key into `ssh-agent` so that it works without a passphrase prompt, and she makes sure auto-update is enabled, since it is off until a user or admin turns it on.